The `user.define_outcome` event starts a Claude Managed Agents session on a grade-and-revise cycle. The harness grades each iteration against a rubric you supply, and the agent revises its work until it passes. It is the default way to begin when the job is a single checkable deliverable, such as an artifact, a report or a PR, and in that case it takes the place of `user.message`. A kickoff uses one of those two events, never both.